**Relaying Claude events from a small worker: do I need the streaming helper?**

*We run lots of little Python workers with tight RAM limits. Each one passes Claude's stream events along to another service and never looks at the finished reply. Is `messages.stream()` overkill here?*

For that job, yes. The Anthropic Python SDK has a lower-level form: call `client.messages.create()` with `stream=True`, and you get a bare iterator of raw events that uses less memory.

```python
for event in client.messages.create(
    model="claude-opus-5-6",
    max_tokens=64000,
    messages=[{"role": "user", "content": "Draft a product announcement"}],
    stream=True,
):
    print(event.type)  # forward the event here
```

What you give up is accumulation. In this form the SDK does not assemble a final message for you. If a worker ever needs the complete reply, move it to `messages.stream()`, the recommended helper, which accumulates state as events arrive.